After a month of generating practice exercises for a language-learning app, the developer tallies which supporting files Claude opened. The list of difficulty levels was read over and over. A file about regional slang was never opened at all.

Both counts are useful feedback on an Agent Skill, the Claude Platform format in which a main `SKILL.md` holds instructions and bundled files are read only when needed. When Claude repeatedly reads the same file, the author should consider whether its content belongs in `SKILL.md` instead, so the difficulty levels are a candidate for moving there.

A bundled file that Claude never accesses has two possible explanations: it might be unnecessary, or it might be poorly signaled in the main instructions. If slang matters to the lessons, `SKILL.md` should say plainly when to consult that file. If it doesn't matter, the file may not be needed.